**Q: Is `ANTHROPIC_GOOGLE_CLOUD_WORKSPACE_ID` mandatory, or just recommended?**

For the beta SDK clients of Claude Models on Google Cloud (Anthropic managed), such as Ruby's `Anthropic::GoogleCloudClient.new`, treat it as mandatory, with two exceptions to know about.

The first is the base URL. If `ANTHROPIC_GOOGLE_CLOUD_BASE_URL` is set, the workspace ID can be omitted. With no workspace ID and no base URL, the client raises an error.

The second concerns routes. Paths that begin with `/v1/organizations/` are organization-level and have no need for a workspace ID, and the user profile routes at `/v1/user_profiles` don't need one either.

A typical setup just exports it:

```bash
export ANTHROPIC_GOOGLE_CLOUD_WORKSPACE_ID="wrkspc_..."
```